A plant finishing setup needs its configuration stored, a readable record of it, a plain account of what was set up, its clock and shift rules, a view of what is still missing and its options for other systems. Six outputs cover these needs: the `## Plant context` memory block, the config profile page, the setup summary, the time configuration report, the gaps list (each missing item, the skills it affects and how each degrades) and the connector options table. All six come from `onboarding`, the setup skill of Anthropic's Claude for Manufacturing plugin.